**How to run the `openshell-policy` demo**

This demo from anthropics/claude-quickstarts runs the quickstart's Discover (staging) phase on one laptop. Run `../openshell/` first, which installs OpenShell 0.1.2 and checks Docker, `jq` and the `ant` CLI. You also need Python 3.11 or later. These steps use the gateway that `../openshell` installs. The gateway can instead run in Docker, for machines where OpenShell's binaries cannot run, and the README notes that the whole demo has run end to end only that way.

1. Install `agentpolicy` and the generated OpenShell gRPC client into `.venv`, then test. The tests need no API access and no OpenShell.

```sh
cd managed-agents/self-hosted-sandboxes/openshell-policy
make dev
make test
source .venv/bin/activate
```

2. Run `make keys`, which copies `policy/` to `state/demo`, trusts a local key there and signs every ceiling (the file capping a profile's network access). `make check` then verifies signatures and proves each profile's grants inside its ceiling. The `hello` ceiling lets curl read `example.com` and nothing else.

3. Run `make apply`. It applies `agents/` and `environments/` with `ant apply` (the demo agent, the reviewer, an environment for each) and maps the worker environment to `hello`. Mint a key for that environment in the Console, run `cp .env.example .env`, and set `ANTHROPIC_ENVIRONMENT_KEY`. A file suits the demo; production keys belong in a secrets manager.

4. Run `make openshell-settings` (proposals on, gateway auto-approval off, OCSF JSON on), `make image` and `make enforce-check`.

5. Leave three services running in separate terminals: `make dispatcher` (the `openshell` poller and `on-work.sh`, with `dispatcher/hook.sh` choosing each session's policy), `make reviewer` (proof first, then the review mode) and `make audit` (collects allowed and denied decisions).

6. Run `make demo`, which creates two sessions with your own credentials from `ant auth login` or `ANTHROPIC_API_KEY`.